**The `cli` relevance signal**

`cli` is a field of `relevance.signals` in a Claude Code plugin's `marketplace.json` entry. It holds an array of command names, which Claude Code compares with the shell commands Claude has run in the current session to decide whether to suggest the plugin. The match is exact, not a glob or a regular expression. The field allows 10 entries of 64 characters each, and a value over the limit invalidates the plugin entry.

```json
"relevance": { "signals": { "cli": ["terraform"] } }
```